Several managers at a marketing agency bring contractors into the agency's Claude organization, and the operations director has been tracking who asked whom in a shared note. The Claude API's Create Invite endpoint (POST `/v1/organizations/invites`) already reports this. Its response has a `created_by` object that identifies the sender. When a User sent the invite, it looks like this:

```json
"created_by": {
  "type": "user_actor",
  "user_id": "user_01WxYzAbCdEfGhJkMnPqRsTu"
}
```

The type `user_actor` marks the sender as a User, and `user_id` is that User's ID. Other senders have other types: `service_account_actor` with `service_account_id`, `admin_api_key_actor` with `admin_api_key_id`, `api_actor` with `api_key_id`, and `anthropic_actor` for Anthropic staff, who aren't named. Code that reads `user_id` should check `type` first and allow for `created_by` being null when the sender isn't recorded.